**`$.state` redraws on write in a Claude Code mod**

`$.state` is reactive state for a Claude Code mod, a plugin that can draw in the interface. Writing a value there redraws every render site that reads it, where a render site is a place such as a pane or the band above the prompt. A `ui.render` hook that reads the value subscribes to it. As a result, a change to a `$.state` value needs no `$.ui.invalidate('ui.render')` call, unlike a change to a plain variable in the mod's module.